`tool_use_id` matching is the rule in Claude API tool use that links an output to its request. Every `tool_use` block, which is Claude's request to run a tool, has a unique `id`. The `tool_result` block that answers it repeats that value in its `tool_use_id` field. The field names differ on the two sides: `id` on the call, `tool_use_id` on the result. With the Python SDK, where `block` is the `tool_use` block and `result` is what the tool returned:

```python
{
    "type": "tool_result",
    "tool_use_id": block.id,
    "content": json.dumps(result),
}
```